**Git requirement for worktree sessions**

Git is required for session isolation in the Claude Desktop Code tab, where turning on **Worktree** runs a session in its own isolated copy of the repository. Most Macs include Git by default. To check, run this in Terminal:

```bash
git --version
```

A printed version number means Git is installed. For Git errors, you can ask Claude in Cowork to help troubleshoot your setup.